Jane Street, a global trading firm, has Claude deployed nearly wall-to-wall across its organization, according to Anthropic's customer case study on the firm. The case study traces how that came about: AI adoption accelerated with each successive model generation, and teams built AI into their daily work. The three areas it names are research, engineering and design.